**Q: Rare condition, U.S. patient: how long does a correct diagnosis take, per the numbers in the Juno story?**

The average is 7.6 years, according to studies cited in Anthropic's case study on Juno, an AI health assistant for chronic illness built on Claude. Those studies found that a person with a rare condition in the U.S. visits as many as eight physicians and receives two to three misdiagnoses on the way to a correct diagnosis. The case study describes rare conditions as having the longest path. The 7.6-year figure is attributed to studies, while the separate estimate of about $30,000 per patient for a U.S. chronic illness diagnosis is Juno's own.